Imagine one codebase that runs on Amazon Bedrock, bedrock-runtime, Claude Platform on AWS, and Azure-hosted Microsoft Foundry, and needs refusals retried by the SDK in each place. The models that work everywhere are Claude Haiku 5.5, Sonnet 5.5, Opus 5, and Opus 5.5. They're also covered on the Claude API, both Google Cloud options, and Foundry hosted on Anthropic. Each of the other supported models is missing from at least one platform's list for client-side fallback, the beta Messages API middleware that performs those retries.